A legal-translation service delivers finished documents to Claude long after the job was requested. One delivery is rejected, and the developer can't find the original call anywhere in the request.

The Claude Messages API returns the 400 error ``unexpected `tool_use_id` found in `tool_result` blocks`` when a result isn't a call's first result and no async call in `messages` has its `tool_use_id`. With async tools, such a follow-up is called a late result. The first step is to search `messages` for a `tool_use` block whose `id` equals the result's `tool_use_id`.

If none turns up because the ID is wrong, perhaps swapped with the service's own job number, the developer corrects it. If none turns up because a message thread contains the call, the late result belongs before any text in the first message of the continue request.